# Reading a rejection after the move to self-hosted Claude Managed Agents 0.20.0

A rejected call tells you little until you know which call it was. Release 0.20.0 of self-hosted Claude Managed Agents introduced a `400` response in three unrelated places, and one configuration area can cause rejections further downstream. Match the failing call to a row.

| The call that failed | Likely reason | Fix |
| --- | --- | --- |
| A request that sends events | It carried more than 50 events. | Split the batch into requests of 50 or fewer. |
| A session update that drops an MCP server | It didn't remove both the server and its toolset. | Remove both in a single update. |
| A read of `sessions/{id}/sandbox`, `sessions/{id}/egress`, `environments/{id}/sandbox_options` or `admin/model_requests/{message_id}` under `/cma-server/` | The `anthropic-beta` header lacks `self-hosted-2026-12-01`. | Add that value to the request itself. |
| An MCP call or a model call | Header or telemetry settings weren't reviewed. | Check your headers and telemetry. |

The second row has a consequence beyond the error. After the failed update, the agent can still use the MCP server, so treat the removal as not done.

For the third row, resist a global fix. The beta belongs on each of those four requests and not in the client's default headers. A deployment that starts from 0.17.0 or earlier adds it after the upgrade.

The last row concerns deployments that set `inference.headers` or `OTEL_LOGS_EXPORTER`, or that export traces. An unchecked configuration there has two other possible results: the server might not start, or it might export its log.